Time to first output carries a condition: it says little about a Claude application that doesn't stream its responses. The metric, abbreviated TTFT, times the first text or tool call after any thinking, and it becomes meaningful once the application starts streaming. If a developer picks TTFT for a non-streaming app anyway, the `/claude-api latency-optimize` workflow uses that choice and states plainly what the timing can and can't show.